**Why are there two things in Claude's reply when I use tools?**

*New to this! I sent a request to the Claude Messages API with a tool and got back two items in the content instead of one. What is each for?*

That is a multi-block assistant message, and it typically contains a text block and a ToolUse block, each with its own audience.

The text block is human-readable text explaining what Claude is doing, for example "I can help you find out the current time. Let me find that information for you".

The ToolUse block is meant for your code. It holds instructions about which tool to call and what parameters to use, such as a call to a function named `get_current_datetime`.